**Manual extended thinking: deprecated on Sonnet 4.6, gone on Sonnet 5**

Manual extended thinking is the Claude API mode in which a request fixes a thinking budget through `budget_tokens`:

```text
thinking: {type: "enabled", budget_tokens: N}
```

It was deprecated on Claude Sonnet 4.6. On Claude Sonnet 5 it is removed, and the request above returns a 400 error. The replacement on Claude Sonnet 5 is adaptive thinking, which is on by default, combined with the effort parameter, which tunes intelligence against token spend.